AdisInsight, the Springer Nature-powered connector that brings pharmaceutical drug and clinical trial intelligence to Claude, provides seven tools. Its Claude marketplace listing names them in this order:

- `search_drugs`
- `get_drug`
- `search_trials`
- `get_trial`
- `search_drug_companies`
- `search_trial_companies`
- `generate_chart`

Four of the names begin with "search," two begin with "get," and one begins with "generate."